**Should we add more tunnel clients? Scaling a Claude Enterprise MCP tunnel**

A tunnel client is counted for each pod or host that runs the tunnel stack of an MCP tunnel in Claude Enterprise. Use the situations below before raising that number.

*You run two pods in one cluster and want a host in a second location.* The total becomes three, which is the most you should run. The count covers all clusters and hosts on the tunnel together.

*You run three and want a fourth.* Stay at three. The tunnel accepts 4 clients at a time, but a change can add one, and the spare slot absorbs it.

*You tested five and they all connected.* The test proves little. Beyond 4, a tunnel client may connect successfully and then be refused when it reconnects later.

*You are seeing long tool calls fail now and then.* Look at the tools. A tunnel client's connections close routinely at any time of day, and whatever call is in progress can fail when they do. A call may run for as long as 240 seconds, and longer calls face more risk. Since the member or Claude must resend a failed call, long-running tools should be safe to repeat.

*You need more than 100 routes.* That maximum applies to the tunnel, and it includes routes for an OAuth authorization server. Once it is exceeded, the stack's tunnel client can't connect and none of the stack's routes work.